**Q: Building an adoption dashboard for Claude Enterprise. Which Plugins API field holds the number of times a skill was used?**

You're looking in the wrong API. Questions about usage, such as which plugins and skills members use and how often, are answered by the Analytics APIs.

The Plugins API handles management. With it, a Claude Enterprise organization can inventory its plugins, publish plugins and new versions from its own pipelines, pick the version members are served, control who can use each plugin, download plugin files for review, and check a Git marketplace before connecting it.

For your dashboard, take the usage figures from the Analytics APIs, and call the Plugins API when you need to see what the organization has or to change it.